Should one session's files stay out of the next session's filesystem? In self-hosted Claude Managed Agents (beta), you get that by letting a poller start a new sandbox for every session it claims. The same layout fits when you want resource limits or per-session network controls. Its name is sandbox per session. A Helm chart covers Kubernetes, and the pattern works whether you deploy the `ant` CLI or an SDK worker (Python, TypeScript, Go).